Overly long answers from the Claude API slow an application down, and there is both a soft fix and a hard one. The soft fix is wording: the prompt tells Claude directly to keep things brief or be less verbose. The hard fix enforces a ceiling, ending the response when the ceiling is hit even if a sentence or word is unfinished, which can leave text that needs cleanup afterward. That ceiling is the `max_tokens` parameter.